Suppose a Claude Enterprise organization tightens its session limit from 28 days to 7 days. A session that is already older than 7 days ends immediately, and a session due to expire beyond the new 7-day limit has its expiration shortened to match. Console accounts follow the same rule when moving to a shorter value. An admin can make such a change at any time by picking another value in the dropdown for Shortened session length.